`report.html`, as produced by the claude-api skill's full eval viewer (`build-report.mjs`), handles attachment files according to their size. Files under about 2 MB are inlined into the page. Larger files are left out of the HTML and stay as download links. This behavior belongs to the full viewer; the lite report from `build-report-lite.mjs` renders no artifacts at all.